Operations is one of three middle-office seats in Anthropic's guide "The AI investment firm", alongside risk management and compliance and legal. The guide's operating model has Claude take on break investigation, inboxes and statement checks for this seat. One item is listed as staying with the operations team, which is deciding which breaks matter.